A tech lead drafting instructions for a coding agent can't decide how much detail to include: name every change, or just state the goal? CodeRabbit hit both failures while building its Claude-based planning system. "We didn't realize what the right level of detail was going to be for that plan," said David Loker, its VP of AI, in Anthropic's May 27, 2026 article. Plans that were too granular went stale the moment the codebase shifted. Plans that were too high-level left room for the agent to fill in assumptions, the original problem the planning layer was meant to solve. CodeRabbit found the working level of abstraction through iteration, which its eval harness, a system for evaluating plan quality, made possible.